**Simplest way to get the Mantle credential onto 300 laptops? Do I have to touch each one?**

No. When Claude Desktop on 3P (third-party inference) uses the Amazon Bedrock Mantle provider, the bearer-token approach needs no per-device preparation. Put the Mantle bearer token in the managed configuration under the key `inferenceBedrockBearerToken`, and it gets distributed to devices in the managed profile. This approach uses a long-lived token and works for any Mantle deployment. The token is then stored statically in that configuration; when that isn't allowed, the alternative is a credential helper set with `inferenceCredentialHelper`.